A project coordinator at a bike rental company has to request access values for the iOS developer, who is adding live chat and a way for customers to book a return call. She does not know which values to ask for.

The Contact Center iOS runbook in the partner-built Zoom plugin (anthropics/knowledge-work-plugins) sorts the credentials of a Zoom Contact Center integration by use case:

- `entryId` is needed for chat, video and ZVA entry points.
- `apiKey` is needed for scheduled callback and campaign/tag use cases.
- If in-client app behavior is needed, the Zoom App credentials and required scopes must be verified as well.

Her project has chat and scheduled callback, so she requests both an `entryId` and an `apiKey`. Getting them right matters, because the runbook names an invalid `entryId` or `apiKey` as one cause of a UI that does not open.